A subtitle-translation tool tells Claude Opus 5.5 to write `END_SCENE` after each scene and cuts generation at that marker. The developer worries that Claude, while reasoning about the instructions, will mention the marker and end the response before any subtitles appear. He starts inventing an obscure marker to dodge this.

The workaround is unnecessary. In the Claude API, `stop_sequences` lists strings that end a response, and they are matched only outside thinking. If Claude Opus 5.5 writes `END_SCENE` while it thinks, the response keeps going. The match counts once the string shows up outside the thinking.

```json
{
  "thinking": {"type": "adaptive"},
  "stop_sequences": ["END_SCENE"]
}
```

The reverse also holds: a stop sequence can't be used to cut the reasoning short. For a hard cap on thinking and text together, set `max_tokens`.